Chen is faking two answers in a test for her Claude Code mod: a stored number and the outcome of a tool call. She gives both the same shape and can't remember which one needs a wrapper.

In `claude plugin test`, these fake answers are stubs, and their shape depends on what they answer. A stub for a mods API call returns an object with a `value` field holding what the call resolves to in the mod. A stub for one of Claude Code's events, such as `turn.step` or `tool.call`, returns that event's own result:

```typescript
// Mods API call: $.store.get resolves to 7
on('store.get', () => ({ value: 7 }))

// Claude Code event: the event's own result
on('tool.call', () => ({ result: 'ok' }))
```

Two calls need care: stubs for `$.session.send` and `$.prompt.fill` also return their event's result.